Restricted compliance configurations and customer-managed encryption keys (CMEK) are the two organization restrictions in the Claude Tag API (beta, Claude Enterprise organizations only) that reach removals as well as additions. When a replacement of a Bundle's repositories or plugins only takes entries away, an organization with a restricted compliance configuration, such as zero data retention, receives `403` `compliance_configuration_restricted`, the same as for every `POST`. For an organization that uses CMEK, the same kind of request can return `403`.